**The shape of the Claude Academy course "Claude with Google Cloud's Vertex AI"**

Claude Academy lists a course titled "Claude with Google Cloud's Vertex AI". It is organized as eight topic modules followed by a Final assessment, in this order:

1. Accessing Claude with the API
2. Prompt evaluation
3. Prompt engineering techniques
4. Tool use with Claude
5. Retrieval Augmented Generation
6. Features of Claude
7. Model Context Protocol
8. Agents and workflows
9. Final assessment

Each of the eight topic modules closes with its own quiz, and the Final assessment holds one more, so the course has 9 quizzes in total. A completion badge is listed at the very end.

The opening module, Accessing Claude with the API, starts with lessons on accessing the API and on Vertex AI setup, then moves to making a request. From there it teaches multi-turn conversations, system prompts, temperature, response streaming, controlling model output and structured data.

At the other end of the course, Agents and workflows is the last topic module. After an introductory lesson with the same name as the module, it presents three workflow lessons: parallelization workflows, chaining workflows and routing workflows. Lessons on agents and tools and on environment inspection follow, and the final lesson is "Workflows vs agents". The quiz for this module takes 5 minutes and is numbered quiz 8 of 9. The item that comes directly after it is the Final assessment quiz.